**Three values from a newly created Zoom meeting**

The Zoom plugin is a partner-built Claude plugin for planning, building and debugging Zoom integrations, published in Anthropic's knowledge-work-plugins repository on GitHub. Its REST API skill contains a concept page called "Meeting URLs vs Meeting SDK Joining", written to clear up a confusion that recurs on forums. Developers ask how to generate a Zoom meeting URL server-side, how to join a meeting via API, and whether `join_url` works with the Meeting SDK. The page begins its answer with what a developer gets back after creating a meeting.

According to the skill, creating a meeting through the Zoom REST API typically yields three values: a `join_url`, a `start_url`, and an `id`. Two of them are links, and each link is meant for a different person.

The `join_url` belongs to the participants. It lets them enter the meeting using Zoom clients or web join links.

The `start_url` belongs to the host. The skill attaches two qualifications to it: it is often time-limited, and it is tied to the host context. Neither qualification is attached to the participant link.

The third value is an identifier and not a link. The `id`, also called the meeting number, is what identifies the meeting.

For the developer who asked about generating a meeting URL server-side, the practical reading is that meeting creation through the REST API typically returns the URLs already, one for participants and one for the host, alongside the meeting number.